The tunnel stack is the software you run inside your network for an MCP tunnel on Claude Platform, a research preview feature. Until it is running and dialed in with the tunnel token, a tunnel created in the Claude Console carries no traffic. There are two deployment routes: Docker Compose runs the stack on a single host, and Helm runs it on a Kubernetes cluster. Each route supports the programmatic-access flow, which uses Workload Identity Federation, and the manual flow, where you supply credentials yourself.